Two versions of a sign-up page are about to be tested against each other, and Aisha, a growth analyst who also writes some code, isn't sure what number should decide the winner. Even after she picks one, the app still has to report it.

The metrics skills in the LaunchDarkly plugin for Claude handle the three parts of that job. They help a user choose the right metric for an experiment or a rollout. They help create that metric. And they help add the `track()` call to the user's code. The plugin connects Claude to LaunchDarkly's hosted MCP server, so Aisha can do this work without leaving her editor. She installs the plugin, signs in to LaunchDarkly when prompted, describes her sign-up experiment to Claude, and asks for help picking the metric, creating it and adding `track()`. The same skills apply when the thing being measured is a rollout.